**How the first MCP review window gets scheduled**

The first Core Maintainer review window of the six-month Model Context Protocol (MCP) cadence runs from the moment the process becomes operational until the soft freeze calculated for the March release. A meeting is put on the schedule only if it leaves room for the complete agenda lead time and voting period. Exact freeze, beta, and release deadlines and the review meetings come from the initial primary and secondary release managers, whom Core Maintainers choose within two weeks of adoption. SEP-3398, accepted 2026-10-14, has those managers publish a transition calendar.